Neither Anthropic's roles nor the bucket owner's administrators can hard-delete a version of retained data under `slab/` or `safeguards-data/slab/` in an Enterprise Frontier Safeguards (EFS) customer-held Amazon S3 bucket. Cleanup there belongs to the lifecycle configuration, which drops a version 3 days after it becomes noncurrent. The block on requests comes from a bucket policy statement that denies `s3:DeleteObjectVersion` on those two prefixes to principal `*`; its `Sid` is `NobodyHardDeletesSlabVersions`. Anyone who intends to empty the bucket has to take that statement out before starting.